**Open-ended chat product on Claude, we keep the EFS key and bucket. What's required per customer?**

Each customer has to be eligible for Enterprise Frontier Safeguards (EFS), and you onboard each one by getting their user profile approved. This is the path for a promptable offering, meaning that end users send open-ended prompts and get open-ended output, when the platform holds the key and bucket.

A user profile is the API record that lets Anthropic tell one customer's requests from others'. Check the customer's eligibility on your systems and mark the profile as eligible; Anthropic then approves or declines. EFS for customer traffic is in beta, and not every approved company can offer it for promptable offerings, so confirm with Anthropic before setup if you're unsure.